Teams choosing a language for Claude Platform work often check which features each SDK covers and whether a feature is beta. For C#, Anthropic's official SDK goes beyond Messages API tool use and the Microsoft.Extensions.AI `IChatClient` integration. It also covers an agent feature that carries the beta label, and that feature is Managed Agents.